**`docker compose up -d` returned without errors, so I'm calling the MCP tunnel done. Anything else worth checking?**

Yes, run the end-to-end check. For MCP tunnels on Claude Platform (research preview), you verify a Docker Compose deployment by calling an upstream MCP server, meaning one of the servers listed under `routes` in the proxy config, from Anthropic's side.

If you deployed the sample MCP server with the route `echo: http://hello-mcp:9000`, its routed URL is:

```
https://echo.<your-tunnel-domain>/mcp
```

The `echo` subdomain comes from the key in `routes`, and the tunnel domain has the form `abcd1234.tunnel.anthropic.com`. When the call fails, the MCP tunnels troubleshooting guide covers connectivity, TLS and routing issues.